A machine learning engineer has to compare several language models for a security product and needs a list of things worth measuring. Kai's evaluation, described in its case study on claude.com, is one template. The cybersecurity startup ran side-by-side tests on representative tasks from Continuous Threat Exposure Management (CTEM), the process of identifying, prioritizing, validating, and remediating exposures.

Kai measured six things: extraction accuracy, schema compliance, hallucination rate, latency, cost, and how much human cleanup each result required. It chose Claude, and its platform routes work across Claude Sonnet and Opus models. Co-founder and CTO Damiano Bolzoni explained the choice. "What stood out about Claude was its consistency," he said. "The combination of analysis, depth, and instruction-following held up across the volume and variety of inputs our customers bring to the platform every day."